# Turn, tool call or run: picking the right thing to cancel

"Cancel" has several meanings in a Claude Managed Agents session (beta) that uses dynamic workflows. A workflow run is the background execution of a program that the agent wrote to coordinate other agents, each working in its own session thread. Each target has its own mechanism.

| Target | What to send |
| --- | --- |
| The agent's current turn | `user.interrupt` with the primary thread's ID or with no `session_thread_id` |
| A call that asks for confirmation | A denial of that call |
| A custom tool call that was allowed | A result with `is_error` set to `true` and text in `content` that gives the reason |
| The workflow runs | A `user.message` that asks the agent to stop its runs |

The first row reaches less far than it appears to. An interrupt ends no run: runs might pause or keep working, and you may be unable to tell which from their events. Tool calls from run threads might also remain waiting on your client afterward, and every one of them needs an answer.

To shut everything down, work in order:

1. Interrupt the turn.
2. Answer or cancel the waiting calls. A `user.message` gets a 400 while the session is `idle` with `requires_action`, although a session with async tools can accept it.
3. If the session is `idle` with `budget_reached`, raise or remove the budget, since messages are refused with 400 until then.
4. Ask the agent to stop its runs, as in this Python SDK call:

```python
client.beta.sessions.events.send(
    session_id,
    events=[
        {
            "type": "user.message",
            "content": [{"type": "text", "text": "Stop your workflow runs."}],
        },
    ],
)
```

Each run that the agent stops ends with `result` `{"type": "stopped"}`.